Parallel tasks, tasks needing isolated context, and independent workstreams with no shared state are good candidates for delegation. Simple tasks, sequential operations, edits to one file, and work that carries context from step to step are better handled directly. When a model such as Claude Opus 4.6 spawns helper agents too often, that dividing line can be written into the prompt with Anthropic's sample prompt for subagent usage:

```text
Use subagents when tasks can run in parallel, require isolated context, or involve
independent workstreams that don't need to share state. For simple tasks, sequential
operations, single-file edits, or tasks where you need to maintain context across steps,
work directly rather than delegating.
```